**Q: When I pass several tag values to Claude's usage analytics endpoint, is it AND or OR? And how do I find untagged usage?**

It depends on the key. In the `tags` filter of the Claude API's beta `GET /v1/organizations/analytics/usage` endpoint, values for one key combine with OR, and different keys combine with AND. An empty value matches usage with no value for that key. This request matches usage whose claude.ai Project tag `cost_code` is `CC4410`, or usage with no `cost_code` value:

```
GET /v1/organizations/analytics/usage?starting_at=2026-03-01T00:00:00Z&tags[claude_project][cost_code][]=CC4410&tags[claude_project][cost_code][]=
```

A request may hold at most 20 values across all keys. The filter returns a 400 for a parent organization's API key or where the organization can't use these tags, and its keys and values can appear in request logs. The endpoint itself rejects organizations with HIPAA readiness enabled.